**Q: If the Claude API sends an enum value that an older SDK version has never seen, the SDK is meant to pass it along rather than error out. Have I got that right for anthropic-sdk-rust?**

Yes, with one exception. Its CLAUDE.md says never to fail on data the version doesn't recognize, because the API adds enum members, union variants and fields, and a new one has to flow through the user's process. Code handles the cases it knows and passes the rest through untouched. This matters most in streaming and middleware code, where a failure tears down the caller's response. The exception is a permission or security decision, which treats an unrecognized value as a denial.